**Setting up a new campaign through `quickdesign meta publish`. Is `--budget` in cents, so I'd pass 5000 for fifty?**

It isn't. In the QuickDesign CLI, `--budget` takes the major unit of the ad account's currency, so fifty is `50`. The output of `quickdesign meta accounts` shows which currency the account uses. A command for a new Meta campaign looks like this:

```bash
quickdesign meta publish \
  --account act_X --page 1234567890 \
  --name "Summer Sale UGC" --objective OUTCOME_SALES \
  --budget 50 --pixel 987654 \
  --design 1234 --design 5678 \
  --caption "Feel the difference" --cta SHOP_NOW --url https://shop.example.com \
  --wait --human
```

Repeat `--design` once for each design. The other flags set the ad account, page, campaign name, objective, pixel, caption, call to action and link. Everything is created PAUSED on Meta until you activate the campaign in Meta Ads Manager.